`### Approved suppliers` is a table in the config profile of Anthropic's Claude for Manufacturing plugin, the plant setup file that every skill reads. Onboarding fills it at Step 8, and the `supplier-quote-request` skill reads it for its candidate list. Its columns are Commodity, Approved and Notes:

```markdown
| Commodity | Approved | Notes |
|---|---|---|
| 4140 bar | VEND-3310, VEND-3402 | |
| Black oxide | VEND-5120 | single source |
```

Black oxide has only one approved supplier, so it is marked single source, which lets the supplier skills flag the situation rather than discover it.